Amara teaches a workshop on building tutoring agents, and the students' accounts all live on Google Cloud. For the exercise on editing an existing agent, she wants a complete command on one slide that students can run after setting a few shell variables.

The Managed Agents Update Agent call on Google Cloud (Anthropic managed) is what she shows. Project and workspace go in the URL, and `gcloud` supplies the access token:

```bash
curl https://claude.googleapis.com/v1/projects/$ANTHROPIC_GOOGLE_CLOUD_PROJECT/locations/global/workspaces/$ANTHROPIC_GOOGLE_CLOUD_WORKSPACE_ID/invoke/v1/agents/$AGENT_ID \
    -H 'Content-Type: application/json' \
    -H 'anthropic-version: 2026-10-21' \
    -H 'anthropic-beta: managed-agents-2026-04-01' \
    -H "Authorization: Bearer $(gcloud auth application-default print-access-token)" \
    -d '{"description": "updated", "version": 1}'
```

Students set `ANTHROPIC_GOOGLE_CLOUD_PROJECT`, `ANTHROPIC_GOOGLE_CLOUD_WORKSPACE_ID` and `AGENT_ID`. Amara explains that `version` guards against concurrent overwrites: the request fails if the number differs from the agent's current version on the server.